**Remote connector: when to choose it over MCPB**

A remote connector is an MCP server that runs on the developer's servers via HTTPS and is accessed through Anthropic's infrastructure. Choose it over an MCPB (MCP Bundle, a local server packaged for Claude Desktop) when you need:

- cloud services and public APIs with centralized infrastructure
- OAuth flows with server-side token management
- distribution across Claude on web, mobile, and desktop
- centralized updates pushed to all users
- public-facing integrations used by multiple organizations